`new AnthropicClient()` creates the Claude API client in the Anthropic C# SDK, and the quickstart calls it without arguments. The Python, TypeScript and Go programs do the same under their own names:

```csharp
var client = new AnthropicClient();
```

```python
client = anthropic.Anthropic()
```

```typescript
const client = new Anthropic();
```

```go
client := anthropic.NewClient()
```

Credentials reach the SDK from outside the code. It reads the `ANTHROPIC_API_KEY` environment variable automatically, and it uses a sign-in from `ant auth login` unless that variable is set.